Bridgewater Associates, an asset management firm, was using Claude on Amazon Bedrock as of September 28, 2023, to create an AI-enabled Investment Analyst Assistant. Anthropic said the tool was meant to support junior members of Bridgewater's team. The project appeared in the announcement in which Anthropic made Claude generally available on Amazon Bedrock, the fully managed service that gives Amazon Web Services customers secure cloud access to foundation models.